On first opening version 1 of the MCP Inspector, a developer saw the status "Disconnected" and had to start the Python MCP (Model Context Protocol) server and load its tools before testing anything. One control on the left side did both jobs: the "Connect" button. It applies only to version 1, since the version 2 inspector now launched by the Python MCP SDK's `mcp dev` command replaces it with a switch on the server's card.